**Turn endings in the middle of an async call**

An ended turn is an ordinary event when using async tools on the Claude API, where a slow custom tool call gets a running result first and its output (a late result) afterward. Claude may end its turn to report on one call while another runs, or to answer the user. There is no wait call to answer at that point. The application waits until a running call has a result, then sends a `user` message containing the late results. Those results can make up the entire message, unless Claude's response was empty.